One shared Python helper sends all the Messages API requests for a theater's box-office tools, and it always tells the model not to reason first. The tools ran on Claude Haiku 5.5 and Claude Sonnet 4.5. Pointed at Claude Sonnet 5.6, they all fail the same way.

The helper sends `thinking={"type": "disabled"}`. Code carried over from Claude Sonnet 5, Sonnet 4.6, Sonnet 4.5, Sonnet 4, Haiku 5.5 or Haiku 4.5 that sends this value to Claude Sonnet 5.6 gets a 400 `invalid_request_error`:

```text
"thinking.type.disabled" is not supported for this model. Use "thinking.type.adaptive" and to minimize thinking, set "output_config.effort" to "low".
```

Claude Sonnet 5.6 accepts only adaptive thinking, in which the model determines when and how much to think. The helper should send `thinking={"type": "adaptive"}` or drop the field, and add `output_config={"effort": "low"}` to keep thinking to a minimum. It also needs a higher `max_tokens` and handling for thinking blocks.